**Why deferred tools are sent in full on every request**

A tool search in the Claude API runs server-side over the definitions in the request, and the API uses the same definitions to turn `tool_reference` pointers into full tools. Each request therefore carries the complete catalog in `tools`. Only Claude's context window shrinks, and `defer_loading` is the field that controls it. Tool search works on Claude 4.5 and later models. This Python SDK call sends a deferred tool whole:

```python
client = anthropic.Anthropic()

response = client.messages.create(
    model="claude-opus-5-6",
    max_tokens=2048,
    messages=[{"role": "user", "content": "What is the weather in San Francisco?"}],
    tools=[
        {"type": "tool_search_tool_regex_20251119", "name": "tool_search_tool_regex"},
        {
            "name": "get_weather",
            "description": "Get the weather at a specific location",
            "input_schema": {
                "type": "object",
                "properties": {"location": {"type": "string"}},
                "required": ["location"],
            },
            "defer_loading": True,
        },
    ],
)
```